The operations dashboard for a podcast-transcription service already shows latency and errors, and its maintainer would like to add a panel listing the times that somebody at Anthropic opened the company's Claude Platform data. Application logs can't supply this, since they only describe the service's own requests.

Access Transparency fits this panel. It gives an organization a record each time someone at Anthropic views its data. The records arrive as `anthropic_access` events in the Compliance API Activity Feed. Reading them requires the Compliance API to be on, and on Claude Platform it takes a Compliance Access Key or an Admin API key that can read the Activity Feed.

The panel needs an honest caption, because Access Transparency does not cover every piece of data in an organization. A workspace also gets no records unless Access Transparency is on for that workspace or for the entire organization.